**Q: When someone types an app idea into Vibecode, what actually does the building behind the scenes?**

Claude Code does. Vibecode runs Claude Code programmatically under the hood, and it serves as the complete engine behind the app-building experience. Anthropic's case study on Vibecode lists four kinds of work that it handles:

- React Native/Expo code generation, producing production-ready front-end code
- Backend creation for APIs, databases, and authentication
- Multi-file code orchestration across complex project architectures
- Tool-based workflows optimized for mobile interaction

What the user sees is a polished interface. A person describes the desired app in plain language, and Claude translates that description into a working mobile application.